**The script is already sitting in the container, so I figured Claude remembers the tool list from my first request. Do I really have to send `tools` again?**

Yes, send it again, and send the same array. In programmatic tool calling on the Claude API, code that paused for a tool result can resume only when the continuation request still lists the code execution tool:

```json
{"type": "code_execution_20260120", "name": "code_execution"}
```

Your own tool definitions matter too. Whatever you put in `tools` on the continuation is the set of definitions that Claude and the running code can use for the rest of the turn. If the script loops over `query_database`, keep that definition in the array with its `allowed_callers` value. The feature requires code execution version `code_execution_20260120` or later.